**`aws:SourceAccount`: a condition to remove**

`aws:SourceAccount` in a key policy makes attaching a customer-managed encryption key (CMEK) fail on Claude Platform on AWS. The reason is that Anthropic's calls to your key send only the source ARN. Delete the `aws:SourceAccount` condition from both service principal statements in the policy. Leave `aws:SourceArn` in place while you do so.